**I'm a solo practitioner. I assume the regulatory-legal setup will still make me name someone who approves my responses to policy gaps?**

No. If you choose "Solo / small firm (no hierarchy)" as your practice setting, the `/regulatory-legal:cold-start-interview` skill in Anthropic's claude-for-legal repository tells Claude to skip the escalation-chain questions. It also reframes the core question. Instead of asking "who approves a material gap response," Claude asks "when do you pull in outside counsel or a colleague for a second opinion." In the practice profile that the interview writes, the escalation field then maps to *consult* and not to *route for approval*.